**Pairing `managed_settings_resolved` with `hook_registered`**

`managed_settings_resolved` and `hook_registered` are Claude Code telemetry events that together reveal sessions missing a hook from the Enterprise Admin Console. Such a session has a `session.id` with a `managed_settings_resolved` event whose `managed_settings.trigger` is `startup`, and no `hook_registered` event for the hook. Group the results by `service.version`. Claude Code before 2.1.336 ignores console hooks and omits `host.name`, so identify those sessions by `enduser.id` or `process.owner`. For sessions on 2.1.336 or later, one cause is a computer that doesn't accept the organization's commands.